Pause points in Resumable Messages, the Claude API beta feature for continuing a stopped turn with a token, are narrower for certain requests. A request can pause only directly after a server tool call or result if it has a strict tool, has an output format, or goes to a model that can't continue an incomplete block. The same restriction reaches some requests with `stop_sequences`, though not all of them.